Anthropic needs the public keys of an Idira Secure Workload Access trust domain before its workloads can use Workload Identity Federation with the Claude API. Whether Anthropic can reach the issuer determines how the keys get there. An unreachable issuer calls for one of the other JWKS source modes, while a public issuer satisfies the requirement of `discovery` mode.